**What a regular user and an admin can each do**

Two colleagues at a logistics firm ask about the same tool. Tomás is a field sales rep with a pile of receipts and expenses. Hana is a Ramp admin who looks after the company's cards and approvals. Each wonders whether the Ramp plugin for Claude is meant for them.

According to Ramp's listing in the Claude marketplace, it serves both, at different scopes. A user connects a Ramp account "to analyze spend and handle receipts, expenses, bills and more." That is the part Tomás needs.

The listing gives admins a further set of tasks: they "can also manage approvals, cards and accounting across the company." Hana's work falls there. The company-wide management of approvals, cards and accounting is described for admins specifically, in addition to the spend analysis and expense handling open to a connected user.